Marek, a backend engineer, has signed in to Google Cloud through `/login` in Claude Code, and his prompts work. He assumed he could now remove his personal Google Cloud login, but a hook that uploads build files to his Google Cloud project has started failing.

What Marek completed is his organization's in-app sign-in, which an admin sets up in the Enterprise Admin Console so that Claude Code signs developers in to the cloud provider. Commands, hooks and MCP servers that Claude Code runs don't use that sign-in. For Google Cloud, they use the developer's own Google Cloud credentials, if any exist. Marek therefore needs his own credentials, such as a `gcloud` login, in place for the hook. Those credentials no longer sign Claude Code's model requests, but they are what his commands, hooks and MCP servers use.